**Can I change how my debate simulator looks? I'd like it to match a style I love.**

You can shape the styling of a Claude artifact, the interactive tool Claude builds, by describing your taste or by showing it. Tell Claude about your favorite brands, design works or aesthetic preferences, or paste in code snippets from designs you like. One example prompt for a debate simulator asked for an offwhite design with a grayscale foundation, desaturated watercolor punctuation, blueprint grids and paper textures, summed up as editorial refinement meeting architectural drawing. The resulting simulator had challenge cards with a torn-paper aesthetic and a response input with paper-grain texture.